A score that moves between two agent runs is informative only if the agent changed and the test did not. Anthropic's forward deployed engineers protect this by improving the agent against an eval set that stays frozen, saving any new cases for the following version. If a mistaken case has to be fixed or dropped, they advise factoring in that edit before the runs are compared. Their December 2026 playbook names the rule "Version and lock the set."